Someone building a Zoom integration with Claude may need a list of every Calendar endpoint whose methods and paths match Zoom's own specification. The partner-built Zoom plugin in anthropics/knowledge-work-plugins on GitHub supplies one. Its methods and paths were generated from the `paths` object of the official Zoom API Hub OpenAPI document, so the inventory mirrors what Zoom publishes for Calendar. The list sits in the plugin's rest-api skill, in the file `references/calendar.md`.